Two agents power a language-school tool that gathers authentic reading material, and the developer labeled them "helper" and "main". Nothing in those labels says what either agent is for or what kind of task to hand it.

Claude Managed Agents (beta) gives each agent a `description`, set in `client.beta.agents.create(...)`. In the two-tier research setup, it states the agent's role and how to use it. The worker on `claude-haiku-5-5` is described by its traits and by the input it expects, one well-scoped question. The lead on `claude-opus-5-6` is described by its job, plus what a spawned copy of it should own. The Python SDK arguments:

```python
# Web researcher
description="Fast, low-cost, read-only researcher. Give it one well-scoped question; it searches, reads, and reports findings with sources."

# Research lead
description="Plans and synthesizes research. A copy can be spawned to own one large sub-analysis."
```

The lead's note about copies matches the `{"type": "self"}` entry in its roster.